A single permission held by an RBAC Role answers two questions: what may be done, and what it may be done to. In the Claude API the first answer sits in a string field called `action` and the second in a field called `resource`, with the vocabulary of actions following the resource kind. A third field, `type`, carries the fixed value `"rbac_role_permission"`. Together these make up the `BetaRBACRolePermission` object, found in the `data` array of `GET /v1/organizations/rbac_roles/{rbac_role_id}/permissions` (List RBAC Role Permissions), a beta endpoint that only Claude Enterprise organizations can call.